Making a second model available does not mean the working model will ask it anything. Anthropic saw this on September 24, 2026, across 20 SWE-bench Pro problems with one attempt apiece. Claude Sonnet 5.5, left at its default `high` effort, never called on Claude Opus 5.5, whether or not the suggested system prompt for coding tasks was present. The mechanism that linked the two models in that consult check was the advisor tool.